Claude Models on Google Cloud (Google managed), the offering that Google operates as part of Google Cloud's Agent Platform, lacks two input sources. The first is the Files API. The second is URL sources, for both images and documents. Code that supplies a picture or a document to Claude by either route depends on a feature that is absent from this offering, so check for both before running that code there.